The command-line tool used by a greenhouse automation team prints only "started" after launching an agent, so operators have nothing to quote when they report a problem. The developer assumes a second lookup is needed to get an identifier.

No extra call is required. In the Go SDK, a successful `client.Beta.Sessions.New` returns the Claude Managed Agents session, and its `ID` and `Status` fields are readable immediately. The error comes first: check `err`, then read the fields.

```go
session, err := client.Beta.Sessions.New(ctx, anthropic.BetaSessionNewParams{
    Agent:         anthropic.BetaSessionNewParamsAgentUnion{OfString: anthropic.String(agent.ID)},
    EnvironmentID: environment.ID,
})
if err != nil {
    panic(err)
}
fmt.Printf("Session ID: %s, status: %s\n", session.ID, session.Status)
```

The same `session.ID` is what later calls use to send a user message, and it completes the session's trace link.